A product manager preparing a prompt for Claude keeps a checklist of everything that might be relevant to a feature review: specs, survey results, support tickets and meeting notes. Her only question so far has been whether each item makes the list.

She is doing context engineering, the work of shaping what a model is given, but covering only one part of it. Its core tension involves three decisions: what to include, where to put it, and what to leave out. The second and third matter because large language models weight the edges of the context window more heavily, and each added item pushes others toward the middle, where they are more easily missed. For her Claude prompt, she should mark which items can be cut, then arrange the remainder so that her most important instructions appear at the beginning and end.